Validation steps and feedback loops are two safeguards to confirm in an Agent Skill (instructions and scripts packaged for Claude) before sharing it. Validation or verification steps belong with critical operations, and feedback loops belong with quality-critical tasks. One way to build in validation is the plan-validate-execute pattern, in which Claude first writes a plan in a structured format, such as a `changes.json` file, and checks it with a script before applying any change.